The Claude 4.6 / 4.5 line accepts `temperature`, `top_p` and `top_k` on Claude API version `2023-06-01`. It consists of Opus 4.6, Sonnet 4.6, Haiku 4.5 and Opus 4.5, the last until it retires on 2027-01-22. Older models that Amazon Bedrock and Google Cloud Vertex AI still serve also accept these sampling parameters. Each of those two platforms sets its own retirement schedule, which determines how long its older models remain available.